The night-shift analyst at a retailer's security operations desk works in ReliaQuest GreyMatter. Since the company adopted Claude Enterprise, she has had a blind spot: nothing that happens in Claude shows up where she investigates threats.

GreyMatter integrates with the Claude Compliance API, which exists so teams can monitor Claude activity inside tools they already use. The integration brings Claude Enterprise activity data into GreyMatter, giving security and IT teams visibility into activity logs to detect threats or unwanted behavior. For Claude Enterprise, the API's activity feed covers user logins, admin actions, and configuration changes.

Setup has two stages. First, the Primary Owner enables the Compliance API at Organization settings > API, which only that role can do, and a key is created with "+Create key" under Keys. Second, the team connects its instance by following the ReliaQuest setup guide.